Every time an engineer leaves, a civil engineering firm loses the reasons behind half its design choices, and the knowledge manager asks how everyday talk could be kept useful. Jaime DeLanghe took on that problem at Slack. According to Anthropic's article "Turning conversation into knowledge: how Slack builds human-agent teams," she joined Slack in 2017 to work on search and machine learning, with a mission to turn workplace conversation into institutional knowledge. She is now Slack's Chief Product Officer. From the start she has believed the goal depends on people working in the open. In practice, that means conversations, decisions and work in progress stay in channels that anyone at the company can read and search. For the knowledge manager, her view points to holding design discussions in those channels.